An office administrator, Grace, used Claude Code to send a batch of event invitations through a connected mail service. The transcript line for the job ends with `outcome unknown.`, and her first instinct is to run it once more to be safe. Doing so could repeat the work.

The batch ran as an MCP task, a long Model Context Protocol tool call carried out by the MCP server. A closing transcript line ending in `outcome unknown.` means Claude Code stopped following that task, and calling the tool a second time may redo what the first call already did. Before calling it again, Grace should learn from the server what was actually done. One way is to ask Claude to use the server's other tools to look up the results of the first run.